**Q: I assumed the regex tool search tool had different options from the BM25 one. What optional fields does each take?**

They share the same set. In the Claude beta Messages API, both the BM25 tool search tool (`tool_search_tool_bm25`) and the regex tool search tool (`tool_search_tool_regex`) accept four optional fields: `allowed_callers`, `cache_control`, `defer_loading` and `strict`. The last two are booleans, and `cache_control` takes a `BetaCacheControlEphemeral` object or `null`.

`allowed_callers` is an array whose values can be `"direct"`, `"code_execution_20250825"`, `"code_execution_20260120"` or `"code_execution_20260521"`.

```json
{
  "type": "tool_search_tool_regex_20251119",
  "name": "tool_search_tool_regex",
  "allowed_callers": ["direct"],
  "defer_loading": false
}
```

Swapping in the BM25 `type` and `name` leaves the rest of this object valid.